# How to keep Design and Slides but turn off design systems in Claude Desktop on 3P

In Claude Desktop on third-party (3P), Design and Slides let users ask Claude for a design, such as a wireframe, or for a slide deck. A design system is a set of brand and style templates that Claude follows when it makes them. An administrator can remove design systems while leaving Design and Slides available.

**1. Check device versions.** The key that controls this, `artifactsDesignSystemsEnabled`, requires Claude Desktop 19.9903.0 or later.

**2. Set the key to `false`.** Add it to the MDM configuration or bootstrap response, next to the keys that turn on Design and Slides:

```json
{
  "artifactsEnabled": true,
  "artifactsDesignEnabled": true,
  "artifactsSlidesEnabled": true,
  "artifactsDesignSystemsEnabled": false
}
```

Leaving the last line out does not turn the feature off. An unset `artifactsDesignSystemsEnabled` means design systems are on, so the explicit `false` is the step that matters.

**3. Tell users what changes.** Two differences are visible to them:

- The **Settings > Design systems** page is hidden. With it gone, nobody can add a design system, update one, remove one, or switch to a different default.
- A conversation offers no choice of design system. Claude also applies no default: neither the organization's default nor the one a user chose for themselves.

Users can still ask for decks and designs, because those depend on `artifactsEnabled` together with `artifactsDesignEnabled` or `artifactsSlidesEnabled`, and all three stay `true` in the configuration above.